"AI for financial rigor" is the tagline attached to one entry in the Claude marketplace on claude.com. That entry offers an MCP server whose stated purpose is to carry a company's institutional intelligence into Claude, and the claim is made in the listing's own words: "Bring Hebbia's institutional intelligence into Claude." The company behind the entry is Hebbia, and the product is called the Hebbia MCP server.